**Pairing session: two developers read a Managed Agents streaming loop in PHP**

Noor and Tomas are going through this excerpt, which uses the beta Claude Managed Agents API in the Anthropic PHP SDK. It omits the message send, which follows the opening of the stream, and the handling of paused tool calls.

```php
$streamingClient = new GuzzleHttp\Client(['stream' => true]);
$stream = $client->beta->sessions->events->streamStream(
    $session->id,
    requestOptions: ['transporter' => $streamingClient],
);

foreach ($stream as $event) {
    match ($event->type) {
        'agent.message' => array_walk(
            $event->content,
            static fn($block) => $block->type === 'text' ? print($block->text) : null,
        ),
        default => null,
    };
    if ($event->type === 'session.status_idle' && $event->stopReason->type !== 'requires_action') {
        break;
    }
    if ($event->type === 'session.status_terminated') {
        break;
    }
}
$stream->close();
```

**Tomas:** Why is the Guzzle client passed to this call and not to `$client`?

**Noor:** The transporter is a request option. Only `streamStream()` needs the streaming one, and every other SDK call stays on the default client.

**Tomas:** I'd have printed `$event->content` directly.

**Noor:** It's a list of content blocks. We walk the list, check that a block's type is `text`, and only then read its `text`.

**Tomas:** What if I also want to show tool calls and errors?

**Noor:** Add arms for `'agent.tool_use'` and `'session.error'`. Leave `default => null` in place, since it skips whatever types we don't handle.

**Tomas:** The two exit checks look uneven. One inspects the stop reason and the other doesn't.

**Noor:** An idle session might be waiting on us, so we leave only when the stop reason type isn't `requires_action`. For `session.status_terminated` the event type is enough.